`## Business context` is the heading under which the `smb-onboard` skill in Anthropic's Small Business plugin has Claude store the owner profile, in the Cowork session memory directory.

```markdown
## Business context
```

Every other skill finds the profile by matching this heading, so Claude must not rename it or change the field names. If a memory file already exists, Claude appends or updates only this block and leaves other content untouched.